Idle time needs an outlet in an agent whose tools take minutes. Once `claude-opus-5-6` has finished its other tasks and a build is still running, polling the build again and again or closing the turn empty-handed would be its only choices without a dedicated way to pause. Async tools on the Claude Messages API supply one: the tool named `wait`, of type `wait_20261101`, whose call your application holds and then answers. If the model instead has news or a reply for the user, it can say so and end the turn, and you send the build's result when it's ready.